At base rates, one million input tokens plus one million output tokens comes to $48 on Claude Fable 5.2: $8 for the input and $40 for the output. Half of that, $24, is the cost of the same volume when it is processed in batches. The feature responsible for the lower bill is the Batch API, which takes 50% off both the input price and the output price of Claude Fable 5.2.